**Q: I'm writing a generic pre-launch checklist for Claude in Microsoft Foundry. What belongs under the "data and legal" heading?**

Four items belong there:

1. **Timing.** A team that has HIPAA or data retention requirements should review how data is handled on Claude in Microsoft Foundry before it sends any data, not after launch.
2. **Terms.** Customers who use Claude through Microsoft Foundry are subject to Anthropic's data use terms, published at https://www.anthropic.com/legal.
3. **Anthropic's role.** Anthropic acts as an independent processor for Microsoft.
4. **Commitments.** Anthropic provides its safety and data commitments on Foundry.

Buying through Microsoft does not take Anthropic's terms out of the picture, so the checklist should link to them directly. Put the first item ahead of any step that makes a test call with real data.